**Q: Which Terraform version for the Anthropic provider? And should the lock file go in .gitignore?**

Run Terraform 1.11 or later with the `anthropics/anthropic` provider. The reason for that floor is write-only secrets, which need Terraform 1.11 or newer, so upgrade any older installation on developer machines and in pipelines alike.

As for the lock file, keep it out of `.gitignore`: `.terraform.lock.hcl` should be committed to your repository. The provider is in beta and breaking changes are expected, so also pin it to a minor version in the root module with a constraint such as `version = "~> 0.3.0"`, choosing the newest minor version on the Terraform Registry.